Race day is over, and the developer of a marathon-results app expected the agent's sandbox setups to expire by themselves. Weeks later they were all still there. She wants last year's setup frozen for reference and a throwaway test one gone.

In Claude Managed Agents (beta), an environment is the reusable configuration for an agent's sandbox, and it persists until someone archives or deletes it. Archiving suits the setup she wants to keep: it becomes read-only and no new sessions can use it. Deleting suits the test one. The Python SDK calls, where `environment` is an environment created earlier:

```python
# See what exists
environments = client.beta.environments.list()

# Inspect one
env = client.beta.environments.retrieve(environment.id)

# Freeze it: read-only, no new sessions
client.beta.environments.archive(environment.id)

# Or remove it
client.beta.environments.delete(environment.id)
```

She picks `archive` or `delete` for each environment in the list.